Dr. Okafor runs a plant physiology lab and wants to send a collaborator the animation that Claude Science in Claude made of root growth over three weeks. He thinks of it as a short video clip and is ready to pass it along.

It is more than a clip. Files for Claude Science animations, and for its interactive charts, networks, 3D views, and maps, include the data they show. Sharing the visualization therefore shares that data as well.

Claude offers two ways to share: the whole chat, or a single result. The same caution covers both. Before choosing either, Dr. Okafor checks the animation file to confirm that the data inside is what he means his collaborator to receive.